**I'm assuming a normal weekly deal recap should query from the fundraising company's side, not the investor's. Have I got that right for the S&P Global funding-digest skill?**

Yes. The funding-digest skill in the partner-built S&P Global plugin says deal flow digests almost always want this setting when calling `get_rounds_of_funding_from_identifiers`:

```
role="company_raising_funds"
```

The other value, `company_investing_in_round_of_funding`, is the investor role, and the skill reserves it for cases where you are specifically analyzing an investor's portfolio activity. Getting this wrong is costly, because the skill warns that an incorrect role comes back empty without any notice.